**Which key services work for bring-your-own-key encryption?**

*Asked by a platform engineer: Our keys live in Azure Key Vault. Does Claude Platform only take AWS keys, and what happens if we switch our key off?*

Azure Key Vault works. A customer-managed key (CMEK) on Claude Platform can come from any of three key management services: AWS KMS, Google Cloud KMS, or Azure Key Vault. You hold the key in that service, and Anthropic uses it to encrypt your organization's data.

Switching the key off cuts Anthropic's ability to read that data, though not at the same instant. Within about an hour of your disabling the key, Anthropic can no longer decrypt the data that the key protects.